**Can a Claude Code hook stop a watched file from changing?**

Preventing a modification, creation or deletion of a watched file is outside what the file-watching hook can do. That hook event, FileChanged, lets a script react to the change but offers no way to allow or block it. A script author who sets `continue` in the output will find that Claude Code throws it away. The output fields that Claude Code does pick up from a FileChanged hook are `systemMessage` and `watchPaths`, the latter being an array of absolute paths that updates which files are watched dynamically.